**Can't I just use my own Sentry auth token for Claude Tag?**

*I've already got a user auth token lying around from a script. Seems quicker than setting up something new.*

An internal-integration token is the better choice for the Claude Tag Sentry connector. A user auth token ties Claude's access to one person, in this case you, while an internal-integration token keeps the access independent of any individual. That matches how the connector is meant to work: Claude connects to Sentry with its own credential. You can create one in Sentry under Settings → Developer Settings → Internal Integrations, limited to the projects Claude should read.